Every time Dmitri opens a new repository in Claude Code, he has to decide about the tool servers that the project lists. He wants to record those decisions once. These are MCP servers, defined in a project's `.mcp.json` file, and three Claude Code settings control them. `enableAllProjectMcpServers` approves every server in project `.mcp.json` files without a prompt. `enabledMcpjsonServers` approves specific servers from a project's `.mcp.json`. `disabledMcpjsonServers` rejects specific servers from it.

For a repository whose servers he wrote himself, the first key fits. Where he wants only the database server, he uses `enabledMcpjsonServers`, and he turns away a server he never needs with `disabledMcpjsonServers`. All three can go in any settings file: user (`~/.claude/settings.json`), project (`.claude/settings.json`), local (`.claude/settings.local.json`), or the managed settings an organization deploys.